An email draft sits open on the screen of an engineer at a physical therapy notes vendor. It asks the company's Anthropic contact to record that the existing organization handles no health data, so that extra safeguards can be enabled there without building anything new.

The email shouldn't be sent. This company has both a Business Associate Agreement (BAA) with Anthropic and Legacy Zero Data Retention (ZDR). With that combination, Enterprise Frontier Safeguards (EFS, in beta on Claude Platform) is used in a new organization instead of the current one.

The current organization must not be confirmed as free of protected health information (PHI). This applies to both channels: the Verification Portal and the Anthropic account team, so writing to a contact is no way around it. The engineer's next step is to plan a new organization for EFS and keep HIPAA readiness off there.